**Letting Claude Tag reach a hostname without a credential**

To open one hostname to Claude without attaching a credential, a Claude Tag admin has two starting points in **Organization settings > Claude Tag**. For all channels that a bundle (a reusable set of access) covers, the admin opens it from **Claude's access > Bundles** and picks **Add**, then **Domain**, under **What's in it**. For a single workspace or channel, the admin opens its page from the **Channels** tab and picks **Add**, then **Domain**, under **Claude's access**. A channel covered by multiple bundles gets every bundle's hostnames. Each allowlisted hostname is a domain entry.